Whether a claude.ai account belongs to a verification program, such as the Cyber Verification Program, can be checked from inside Claude Code, Anthropic's agentic coding tool. Version 2.1.335 introduced a command for viewing the programs that the account is in. The command's name is `/access`.